**Q: Flaky network, headless box. Does Claude Code retry MCP connections, and how does OAuth work with no browser?**

Claude Code 2.1.191 (June 24, 2026) addressed both for MCP (Model Context Protocol) servers.

Capability discovery, meaning the `tools/list`, `prompts/list` and `resources/list` requests, began retrying transient network errors with short backoff. MCP OAuth got a more limited retry: discovery and token requests retry once after a transient network error.

For headless environments, the same release made MCP OAuth skip the browser popup and go straight to the paste-the-URL prompt. These retries are for transient network errors. An HTTP 404 was handled separately in 2.1.191 with a better message, which shows the URL and points to your MCP config.